Going full screen doesn't have to end the dialogue between a user and an MCP App in Claude. The user can keep directing the app by talking to it through Claude, and what makes that possible is the conversation composer, the message input that can stay on screen in full screen mode. A developer building one of these interactive interfaces should plan the full screen experience on the assumption that the composer may be visible.